**`max_items` in `anthropic_beta_rbac_roles`**

`max_items` is the one optional argument of the `anthropic_beta_rbac_roles` data source in the Anthropic Terraform provider, which is in public beta. Its type is Number, and it sets the maximum number of items, here RBAC (role-based access control) Roles, that the data source fetches. When it is left unset or set to 0, all items are fetched, so the following line imposes no limit:

```hcl
max_items = 0
```